**The beta Models API: endpoints and basic types**

The beta Models API of the Claude platform has two endpoints. One lists the models that are available, and the other returns a single model chosen by its ID:

```
GET /v1/models
GET /v1/models/{model_id}
```

Information about what a model can do is held in an object named `BetaModelCapabilities`. The smallest building block of that description is `BetaCapabilitySupport`, an object with exactly one field, a boolean called `supported`, which says whether the model supports the capability in question:

```json
{ "supported": true }
```

Larger capability objects are assembled from this block. `BetaServerToolsCapability` is a compact example. It covers two tools, web search and code execution, and gives each its own entry, `web_search` and `code_execution`, next to an overall `supported` boolean. The two entries have a precise meaning. An entry is true when the model supports at least one version of that tool. It does not promise that every version of the tool works with the model.

The API also defines a type for a Claude model line. `BetaModelLine` is a string with five values: `"haiku"`, `"sonnet"`, `"opus"`, `"fable"` and `"mythos"`. The API reference notes that more lines may be added as new values, so these five are not a closed set.